Claude Marketplace is where people using Claude find connectors and plugins. For that reason, Anthropic says, an approved listing puts a product in front of those users across Claude's apps. Members of Claude Startups, Anthropic's program for founders building companies on Claude, get hands-on help building their listing and submitting it for review, according to the October 6, 2026 announcement.